**Can the Compliance API tell me whether moving an artifact bumped people's permission level up or down? Also, some move records have no counts at all.**

Two fields on the `claude_artifact_moved` activity from `GET /v1/compliance/activities` cover this. `member_raised_count` is the number of people whose individually shared access level was higher after the move than before, and `member_lowered_count` is the number whose level was lower. The level being compared is the one that comes through the folder holding the artifact and the folders containing that folder.

Records without counts are expected. All four member counts, `member_gained_count`, `member_lost_count`, `member_raised_count` and `member_lowered_count`, are absent when they could not be determined, so an absent count is not the same as zero.